**The edit modes of NotebookEdit**

NotebookEdit, the Claude Code tool that edits Jupyter notebooks one cell at a time, offers three edit modes:

- `replace` overwrites the source of the target cell. It is the default mode.
- `insert` adds a new cell after the target cell. It requires `cell_type` to be `code` or `markdown`. When no `cell_id` is given, the new cell lands at the start of the notebook.
- `delete` removes the target cell.

The target is the cell named by `cell_id`.